One diff can be present in an eval report for a Claude app while the other is absent, because the claude-api skill's report builder gets them from different files. When the cumulative comparison against the baseline is the one missing, the variant directory lacks before/after copies of the edited files, named `<name>.before.<ext>` and `<name>.<ext>`. When the diff view inside Harness Changes is the one missing, the directory lacks a unified diff of the edited harness files cut against the user's real source paths, which is saved as `change.patch`.